A furniture-rental company that stores its data outside the US trims Claude's GitHub access for Slack with a nightly script. Its summary prints a blank where the dropped project's name should be.

In the Claude Tag Activity Feed, `github_access_changes` on `ccr_agent_proxy_profile_updated` shows a repository removed from a Bundle only by ID in two cases. The first is this one: the change used the Claude Tag API (beta, Claude Enterprise organizations only), and the organization stores data outside the US. The second is an organization that uses, might use, or couldn't be checked for a customer-managed encryption key.

The summary should read the GitHub IDs in `repo_ids_removed` rather than the names in `repos_removed`, then look up display names in the company's own records. IDs are the safer choice anyway, because names in these events can be out of date.